During an on-call shift at a streaming company, Sofia wants to check a bot identity in the Claude API straight from her terminal, with no code project to set up.

A single curl command against the Claude API's Get Service Account endpoint does it. The endpoint retrieves a service account, a named non-human identity in her organization, by its `svac_...` ID:

```bash
curl https://api.anthropic.com/v1/organizations/service_accounts/$SERVICE_ACCOUNT_ID \
    -H 'anthropic-version: 2026-10-21' \
    -H "Authorization: Bearer $ANTHROPIC_API_KEY"
```

She sets `SERVICE_ACCOUNT_ID` to the account's ID. The variable name `ANTHROPIC_API_KEY` can mislead: the value sent as the bearer must be an OAuth access token with the `org:admin` scope, not an Admin API key, which this endpoint does not accept. Sofia can obtain such a token with `ant auth login --scope org:admin` or through a workload identity federation rule.